# Choosing tiers in a Claude Code mod test

In Claude Code, a tier is a mod's place in the order mods run in. The `claude-code/testing` kit sets tiers in two ways, depending on which mod you are placing.

| Mod to place | What to write | Tier if you write nothing |
| :- | :- | :- |
| The mod under test | One `tier(...)` call at the top of the test file, with `prepend`, `append` or `builtin` | `user` |
| An extra mod written inline | A `tier` field on that mod's object | `user` |

**Your mod belongs in `user`.** Leave `tier` out of the file, since `user` is the default.

**Your mod is a policy mod.** A policy mod can refuse other mods before they load. Import `tier` next to `expect` and `test`, then call `tier('prepend')` so that it loads ahead of every other mod.

**The test needs another mod present.** Give `test` an options object ahead of the test body and list the mod in its `plugins` array. Each entry has a `name` and a `register` function. Add the `tier` field only when that mod should load somewhere other than `user`.

```typescript
import { expect, test, tier } from 'claude-code/testing'

tier('prepend') // places the mod under test

const helper = {
  name: 'helper',
  tier: 'append', // places this inline mod
  register(on) {
    on('tool.call', async ($, e, next) => {
      return { result: 'helper answered' }
    })
  },
}

test('runs with an appended mod', { plugins: [helper] }, async ($, on) => {
  // stubs, events and checks go here
})
```

The function and the field share a name but act on different mods.